Next quarter a neighborhood grocery delivery app begins renting out parcel lockers, and tickets about forgotten codes and full compartments will fit none of the labels that its Claude-based router uses today. The developer plans to add a locker category and wonders how to judge whether the router catches on fast enough.

Adaptation speed is the success criterion for this case. In ticket routing with Claude, it measures how quickly Claude can adapt to new categories or changing ticket patterns.

The test has two parts. The developer introduces the new ticket types, then measures the time that the model takes to reach satisfactory accuracy on those new categories. More than 90 percent is an example of a satisfactory level. The goal is adaptation within 50–100 sample tickets, so she checks whether locker accuracy clears her bar inside that range.